On Claude Platform on AWS, workspace geo is fixed. Workspace geo is the data residency setting for where data is stored at rest and where endpoint processing, such as image transcoding and code execution, occurs. It is not configurable on this platform, and Claude Managed Agents sessions there run with workspace geo `"us"`, currently the only available value. Workspace geo is independent of inference geo, the `inference_geo` setting that controls where model inference runs.